Owen maintains internal tools at an architecture firm. He has been giving Claude Code standing instructions through a CLAUDE.md file, and now he wants to hand a set of instructions to colleagues as something they can install.

The README of Anthropic's Explanatory Output Style plugin describes a pattern that fits. That plugin uses a SessionStart hook to inject additional context into every session. The README says that "this SessionStart hook pattern is roughly equivalent to CLAUDE.md, but it is more flexible and allows for distribution through plugins." The equivalence is described as rough, not exact. For Owen, the useful difference is distribution: instructions delivered by a SessionStart hook can ship inside a plugin. He can study a working example in `plugins/explanatory-output-style` in the GitHub repository `anthropics/claude-plugins-official`.